**`left_click` and the confirmation-style members**

`left_click` belongs to the catch-all group of members (browser actions) in the beta browser toolset of Anthropic's Python and TypeScript SDKs. The group covers everything other than `screenshot`, `zoom`, `navigate`, the four tab members and the six string members. Each returns nothing or one line of text. Claude first reads a short confirmation such as `Clicked.`, then any returned line in its own text block. Local paths in that line aren't hidden by the SDK.